Before altering a Claude API conversation in progress, check what kind of change it is. An edit to earlier messages, the tool list, or the system prompt may invalidate the blocks of Claude's reasoning that come after it; this is the edited-history risk for thinking blocks. Sending a different `type` in the `thinking` object than the previous request used, such as `"disabled"` after `"adaptive"` on a model that accepts `"disabled"`, has another effect: a cache miss on the cached messages.